**How can I tell ahead of time whether a new, non-local redirect URI will put my live Sign in with Claude app back in review?**

Compare its domain with what the app already uses. If the new URI falls under the same proven domain as your homepage, or as a redirect URI that's already registered, no review starts. On any other domain, adding it starts a review. Either way, both the new URI and the homepage must be on a proven domain, meaning one whose control you've confirmed through DNS.

Suppose the homepage is on `example.com` and a registered URI is on the proven `example.net`. Adding `https://id.example.net/return` starts no review, but a URI on `example.org` does. Sign in with Claude is a beta feature.